# Approve, deny or set directly: handling a member who wants more usage credit

This guide applies to the Claude Enterprise Admin API, a public beta available to organizations on Enterprise plans with usage credits enabled. Every call below needs an Admin API key with the `write:spend_limits` scope. A spend limit increase request is the record created when a member asks for more usage in claude.ai.

**The member has a pending request and you agree with it.** Call `POST /v1/organizations/spend_limit_increase_requests/{id}/approve`. Approval writes the same per-user spend limit row that `POST /v1/organizations/spend_limits` writes, and it also resolves the request.

**You want to change a limit without answering a request.** Call `POST /v1/organizations/spend_limits`. This endpoint does not transition a pending request, so if the member has one, it remains `pending` even though the new limit is in place. To close the request, use the approve endpoint.

**You disagree with the request.** Call `POST /v1/organizations/spend_limit_increase_requests/{id}/deny`. For 30 days from the request's `resolved_at` timestamp, claude.ai hides the request button from that member.

**You denied a request and changed your mind.** Both `denied` and `approved` are terminal, so the old request will not change status. An admin can still raise the member's limit directly at any time, including during the 30 days.

**Your own system tells members the outcome.** Anthropic emails the member by default on both approval and denial. Pass `suppress_notification: true` on the approve or deny call to stop that email.

There is never a choice among several open requests from one person, because each member has at most one `pending` request at a time.